Several features of an ordinary browser are missing or reduced when a web app runs as a Zoom App inside the Zoom client. Browser extensions are unavailable. Browser-level storage cannot be accessed across different apps. Support for `window.open` is limited. The Zoom Apps architecture reference, part of the partner-built Zoom plugin in Anthropic's knowledge-work-plugins GitHub repository, names a replacement for that last case: call `zoomSdk.openUrl()` from the `@zoom/appssdk` SDK instead.